A product manager creating an agent in the Claude Console wants to attach the private connection her engineer made that morning, but it is absent from the list.

The list is the agent's **+ MCP Server** picker, and the connection is an Anthropic MCP tunnel, which lets Claude call an MCP server inside a private network. The `/create-docker-mcp-tunnel` command in the mcp-tunnels plugin gives two causes: the tunnel has no active certificate, or she is looking in the wrong workspace.

For the first, a CA (certificate authority) certificate must be registered. On the tunnel detail page, **Certificates** → **Add certificate** accepts `data/ca.crt` from the deployment directory. The status then flips to **Active**, and the tunnel does not appear in the picker until this is done. For the second, she opens the session in the workspace where the tunnel was created.